**Is there a slash command in Anthropic's financial-services repo for leveraged buyout work, and where does it live?**

Yes. The GitHub repository anthropics/financial-services includes an `/lbo` slash command in its financial-analysis vertical plugin. A vertical plugin in that repository is a bundle of skills, slash commands and data connectors grouped by financial-services vertical. LBO stands for leveraged buyout, and the command's description reads "Build an LBO model for a PE acquisition", where PE means private equity.

The definition is a Markdown file at `plugins/vertical-plugins/financial-analysis/commands/lbo.md`, and the description appears in its frontmatter:

```yaml
description: Build an LBO model for a PE acquisition
```

The repository's README states that nothing in it constitutes investment, legal, tax, or accounting advice.